# Code review: rejecting a request when the client lacks elicitation

**Context.** A Model Context Protocol (MCP) server, written against specification version 2026-07-28 and served over HTTP, needs the client's `elicitation` capability to process one request. The client did not declare it in the request's `clientCapabilities`. The proposed response is:

```json
{
  "jsonrpc": "2.0",
  "id": 1,
  "error": {
    "code": -32601,
    "message": "Server requires the elicitation capability for this request"
  }
}
```

**Comment 1: wrong code.** Code -32601 is `MethodNotFoundError`, which fits a method gated behind a *server* capability that the server did not advertise. Here the undeclared capability belongs to the *client*, so the response should be `MissingRequiredClientCapabilityError`, code -32021 (`MISSING_REQUIRED_CLIENT_CAPABILITY`).

**Comment 2: `data` is missing.** For -32021 the `error` object has to include `data` shaped as `{ requiredCapabilities: ClientCapabilities }`. Naming the capability only in `message` does not satisfy the type.

**Comment 3: check the HTTP status.** The status code for this error MUST be `400 Bad Request` over HTTP.

**What is already right.** The envelope needs no change. `MissingRequiredClientCapabilityError`, like `UnsupportedProtocolVersionError`, describes a full response that inherits from `JSONRPCErrorResponse`. It carries `jsonrpc: "2.0"`, an `id` of type `RequestId` that is optional, and an `error` field that holds the fixed code along with the mandatory structured `data`.

**Revised response**, sent with `400 Bad Request`:

```json
{
  "jsonrpc": "2.0",
  "id": 1,
  "error": {
    "code": -32021,
    "message": "Server requires the elicitation capability for this request",
    "data": {
      "requiredCapabilities": {
        "elicitation": {}
      }
    }
  }
}
```